Independent confirmation of how Anthropic uses a customer-managed encryption key (CMEK) comes from the organization's own cloud KMS audit log, which shows key usage patterns. That log cannot list every human read, because keys are cached briefly and some reads may produce no separate decryption entry. For a view-by-view account of Anthropic personnel looking at covered Claude API content, the organization should rely on the `anthropic_access` events of its Access Transparency feed.